To get a written version of what is said in a recording kept in a MegaScenes library, a user can turn to a Claude marketplace plugin made for that job. It accepts either audio or video files from the library, and from their speech it produces text along with SRT subtitles that carry timestamps. The plugin's name is Transcription & Subtitles.